**Why a story request to Claude can come back in many shapes**

Length, cast size and structure are all undecided when someone asks Claude only to "write a short story about a character who discovers a hidden talent." The reply might run to 2,000 words or stop at 200, and it might follow five characters or just one. That spread comes from a vague prompt. The remedy given in the Claude with Amazon Bedrock course on Claude Academy is to add specific guidelines, which shape the story to fit what the requester needs far more closely.